**Comparing the Claude Code keys that stop, exit or redraw**

Several default Claude Code shortcuts look related but act on different things. They differ in reach and in whether they ask for confirmation.

**Stopping work.** Ctrl+C runs `app:interrupt` and cancels the current operation. It belongs to the `Global` context, so it applies everywhere in the app. Ctrl+X Ctrl+K runs `chat:killAgents`, an action of the `Chat` context (the main chat input area) aimed at background subagents. It stops every one running in the session, and it also turns off artifact auto-replies for the remainder of that session. You confirm it by pressing the shortcut twice within 3 seconds, and you can press it while a background subagent's permission prompt is open.

**Leaving.** Ctrl+D runs `app:exit`. Its confirmation window is shorter: two presses within 800ms exit Claude Code.

**Repainting.** Three actions redraw the display. `app:redraw` forces a terminal redraw and is unbound by default. `chat:clearInput`, on Ctrl+L, forces a full screen redraw and keeps both your input and the conversation. `chat:clearScreen`, on Cmd+K, is the same as `chat:clearInput`. The word "clear" in those two names does not mean the draft or the conversation is discarded.

**Changing the view.** Two more `Global` actions change what you see. Ctrl+O (`app:toggleTranscript`) toggles the verbose transcript, and Ctrl+] (`app:openArtifact`) reopens the most recent artifact of the session.